**Parallel execution optimization**

Parallel execution optimization is advice from the advanced reference of plugin-dev's hook-development skill: because Claude Code hooks run in parallel, they should be designed to be independent of each other. Its example attaches three hooks to `PreToolUse` with matcher `"Write"`, and all three run simultaneously, which reduces total latency.

```json
{
  "PreToolUse": [
    {
      "matcher": "Write",
      "hooks": [
        {"type": "command", "command": "bash check-size.sh", "timeout": 2},
        {"type": "command", "command": "bash check-path.sh", "timeout": 2},
        {"type": "prompt", "prompt": "Check content safety", "timeout": 10}
      ]
    }
  ]
}
```